**Sending cited Claude answers back in a follow-up turn**

In a multi-turn chat about documents on the Claude API, earlier assistant answers return to the model together with their citations. The quoted passages inside those citations add nothing to the input token count of the follow-up request. They were not counted as output tokens in the original response either, since the model emits citations in a standardized internal format that gets parsed into quotes and location indices. The convenience field that carries each quote, uncounted in both directions, is `cited_text`.